**Q: On my Linux boxes I prefer installing everything through the distro's package manager. Is the curl script the only way to get Claude Code?**

It's not the only way. The Claude Code terminal CLI can also be installed with the apt, dnf, or apk package managers on Debian, Fedora, RHEL, and Alpine. If your machines run one of those distributions, you can keep to your usual workflow.

The script you're referring to, `curl -fsSL https://claude.ai/install.sh | bash`, is the native install for macOS, Linux, and WSL, and it is the recommended method. Once Claude Code is installed, start it by changing into a project directory and running `claude`.